**`scripts/office/soffice.py` and preinstalled packages in the `pptx` skill**

`scripts/office/soffice.py` is a LibreOffice wrapper shipped with the `pptx` skill in Anthropic's anthropics/skills repository. It exists because bare `soffice` hangs in the skill's sandbox. The skill also states that `pptxgenjs`, `react-icons`, `react`, `react-dom` and `sharp` are preinstalled there, so a script should `require` them directly, and `npm install` is for the case where a `require` fails.

```
scripts/office/soffice.py --headless --convert-to pdf deck.pptx
```